**The `Anthropic` client in the financial Skills notebook**

`Anthropic` is the client class of the Anthropic Python SDK, imported with `from anthropic import Anthropic`. The Claude Cookbook notebook "Claude Skills for financial applications" (October 15, 2025) constructs it after `load_dotenv` loads a `.env` file and `os.getenv` reads the key. A missing key raises a `ValueError` before any client is created.

```python
import os
from pathlib import Path
from anthropic import Anthropic
from dotenv import load_dotenv

load_dotenv(Path.cwd().parent / ".env")
API_KEY = os.getenv("ANTHROPIC_API_KEY")
if not API_KEY:
    raise ValueError("ANTHROPIC_API_KEY not found. Please configure your .env file.")
client = Anthropic(api_key=API_KEY)
```